**Helpers that leave no files behind**

Oskar's release script creates two temporary helper files for Claude Code, runs a session, then deletes them. CLI-defined subagents replace that routine. He passes JSON to `claude --agents` at launch, and the subagents exist for that session only, never saved to disk, which suits quick tests and automation scripts. A single call can define several. On macOS, Linux or WSL:

```bash
claude --agents '{
  "code-reviewer": {
    "description": "Expert code reviewer. Use proactively after code changes.",
    "prompt": "You are a senior code reviewer. Focus on code quality, security, and best practices.",
    "tools": ["Read", "Grep", "Glob", "Bash"],
    "model": "sonnet"
  },
  "debugger": {
    "description": "Debugging specialist for errors and test failures.",
    "prompt": "You are an expert debugger. Analyze errors, identify root causes, and provide fixes."
  }
}'
```

In Windows PowerShell, the same JSON goes inside a here-string that opens with `@'` and closes with `'@`.